A game studio generates dialogue drafts with Claude through Microsoft Foundry. It has two Azure subscriptions, one for prototypes and one for the title in production. A tools programmer wants to write down how much of each team's traffic Anthropic keeps, and he plans to ask once and copy the answer into both teams' notes.

Copying one answer is unsafe, because retention on Claude in Microsoft Foundry is set at the level of the Azure subscription. For each subscription, Anthropic configures what it retains from the calls made through Foundry. The prototype subscription and the production subscription each have their own retention settings to confirm.

To learn them, he can contact the studio's Anthropic account team or its Microsoft seller; either one is a valid route. The question should identify both subscriptions so that each gets its own answer.